`@anthropic-ai/sdk`, Anthropic's TypeScript SDK package for the Claude API, begins using API version `2026-10-21` at version 1.0.0. A TypeScript integration on `2023-06-01` switches by upgrading the package to 1.0.0, because an SDK's major version sets the API version its requests use. Calls to models numbered 4.6 or lower on Amazon Bedrock should remain on the SDK version they use today.